Brightdeck, also named A.I. Slides by Brightdeck, is a plugin listed in the Claude marketplace. Its listing carries the tagline "Create presentations and slides, compatible with PowerPoint" and offers an Add to Claude link. The plugin's job is to make PowerPoint presentations right inside Claude, so the request for a deck and the work on it take place in Claude itself.